`mcp_servers` and `container` behave the opposite way from `system` and `tools` in a message thread, the Claude Messages API beta (header `message-threads-2026-08-12`) that keeps a conversation on the server for a short time. The latter pair is sent only when the thread is created. The former pair must be included in each request that uses it, the create request and continue requests alike. The API stores neither MCP server URLs, nor MCP tokens, nor the container `id`, so it has no saved copy to draw on.